**Copying last year's Google setup into a new project**

A wine importer's developer is starting a tasting-note translator and copies the `AnthropicVertex` setup from an earlier app. This time the company reaches Claude through Google Cloud under the arrangement that Anthropic runs, and she holds a workspace ID that she is unsure where to put.

Her offering is Claude Models on Google Cloud (Anthropic managed). The Anthropic TypeScript SDK supports it through the `AnthropicGoogleCloud` client, which is in beta:

```bash
npm install @anthropic-ai/google-cloud-sdk
```

The workspace ID goes in either of two places. She can pass `workspaceId` to the `AnthropicGoogleCloud` constructor, or set the `ANTHROPIC_GOOGLE_CLOUD_WORKSPACE_ID` environment variable.

The client she copied is a distinct one. `AnthropicVertex`, from `@anthropic-ai/vertex-sdk`, belongs to Claude Models on Google Cloud (Google managed).